Links tapped inside a support chat are opening in the wrong place, and the tester who found the bug, Amara, is reading the Zoom Virtual Agent iOS sample to see where the decision gets made. She finds one piece of code that handles links and assumes it is the only one.

It may not be. According to the Virtual Agent iOS reference map in the partner-built Zoom plugin of Anthropic's knowledge-work-plugins GitHub repository, URL routing policy, meaning the rules for where a URL goes, is not kept in a single place in the samples. The map observes that it "is split between delegate interception and message-handler command processing." Amara therefore has two mechanisms to read: the delegate code that intercepts URLs, and the message handler code that processes commands. Checking only one leaves part of the policy unseen.